**How a customized tool loop ends: PHP and Ruby compared**

Code that changes tool results inside a tool runner loop must still let the loop finish. The PHP and Ruby tool runners, both in beta, arrive at a `tool_result` block carrying `cache_control` (the prompt caching marker) from opposite directions, and their endings differ accordingly.

**PHP ends by leaving state alone.** No callback can modify the block the PHP runner generates, so you substitute your own. In the body of `foreach ($runner as $message)`, with `$searchDocuments` as the tool:

```php
$toolResults = [];
foreach ($message->content as $block) {
    if ($block instanceof \Anthropic\Beta\Messages\BetaToolUseBlock) {
        $toolResults[] = [
            'type' => 'tool_result',
            'tool_use_id' => $block->id,
            'content' => $searchDocuments->run($block->input),
            'cache_control' => ['type' => 'ephemeral'],
        ];
    }
}

if ($toolResults !== []) {
    $runner->pushMessages(
        ['role' => 'assistant', 'content' => $message->content],
        ['role' => 'user', 'content' => $toolResults],
    );
}
```

Two messages are pushed because `pushMessages()` cancels the runner's own append for that one turn. No `break` appears. A turn containing no `BetaToolUseBlock` produces an empty array, nothing is pushed, and the loop exits.

**Ruby ends by explicit breaks.** The Ruby runner performs its append as usual, and your code mutates the appended entry:

```ruby
loop do
  message = runner.next_message
  break unless message

  tool_results_message = runner.params[:messages].last

  if tool_results_message && tool_results_message[:role] == :user && tool_results_message[:content].is_a?(Array)
    tool_results_message[:content].each do |block|
      if block[:type] == :tool_result
        block[:cache_control] = {type: "ephemeral"}
      end
    end
  end

  break if message.stop_reason != :tool_use
end
```

There are two exits. The first fires when `next_message` gives nothing back. The second fires when the message stopped for a reason other than `:tool_use`. The `if` in the middle only decides whether blocks get tagged and has no part in termination.

The PHP condition therefore does double duty, controlling both the push and the exit, while Ruby keeps the editing test and the stopping tests separate.